**`metadata` and `Metadata` on a session**

`metadata` is a field on a Claude Managed Agents session (beta), spelled `Metadata` in the C# and Go SDKs. For a self-hosted sandbox, it holds references to the files that your own code will stage for that session. An S3 path is one example of such a reference, and a commit SHA is another. Writing a reference there doesn't cause Anthropic to mount anything: your spawn script or `--on-work` handler reads the field and fetches the content.